An eval made only of hard cases gives a misleading cost picture for any setup that picks among Claude models by predicted hardness. All of those cases end up on the big model, so the team pays the overhead of routing and saves nothing. Savings exist only across the whole mix of traffic, and they remain a calculation on paper until the predictor is actually tested. This is why a difficulty-router is priced on the full traffic frame.